**Q: Total beginner with Zoom OAuth here. Which flow fits which kind of app, and in what order should I learn things?**

The Zoom plugin's zoom-oauth skill maps four flows to use cases: S2S (Server-to-Server) for backend automation, User for SaaS apps, Device for devices with no browser such as TVs and kiosks, and Chatbot. Mobile apps and single page apps (SPAs) use PKCE, Proof Key for Code Exchange. Its quick start path runs in this order:

1. Run preflight checks (`RUNBOOK.md`).
2. Choose your flow.
3. Understand the token lifecycle, where refresh token rotation is a common pitfall.
4. Implement the flow.
5. Fix redirect URI issues.
6. Implement token refresh.
7. Troubleshoot errors in the 4700-4741 range.